**Our KMS provider has the occasional outage. What happens to Claude traffic if our encryption key is unreachable for a while?**

With customer-managed encryption keys (CMEK), an outage of your key management service (KMS) is one thing that can stop Anthropic from reaching your key. Requests that store data under the key might then still succeed for up to 1 hour. That is a possibility, not a guarantee. After that, those requests fail until Anthropic can reach your key again.

On Claude Enterprise, the affected requests include messages in chat and in voice mode, so a longer outage reaches the people using those features.